**ConfigMap settings for an Agent Proxy hook**

Three values define how a Kubernetes deployment of Claude Code's self-hosted Agent Proxy receives its request hook. The ConfigMap that holds the hook carries:

```yaml
immutable: true
```

The mount uses these two settings, delivering the single file `request`:

```yaml
subPath: request
defaultMode: 0755
```

The destination folder is made in the image. For the proxy to run the hook at all, the pod spec's `env` must name that folder in `SELF_HOSTED_AGENT_PROXY_HOOKS_DIR`.